In a board-game rules referee app, Claude Haiku 4.5 reasons, looks up a rule with a tool, reasons again, checks an errata list, then reasons once more and gives its ruling. The developer assumes a player's "but why?" costs only that last piece of reasoning and that the earlier pieces remain.

All three go. These pieces are thinking blocks, and on the Claude API, Claude Haiku 4.5 keeps them only for the turn in progress. A user message that isn't a tool result removes every earlier block, including the two written ahead of tool calls. The prompt cache therefore misses from the oldest block, before the rule lookup, rather than from the newest.

If follow-ups need that reasoning in context, thinking block clearing can change the default, or the app can use Claude Sonnet 5.5, which keeps thinking from all earlier turns and uses more context window as a result.